The Apollo plugin for Claude Code and Cowork consumes Apollo credits for some operations. People enrichment, which all three of its skills use (`/apollo:enrich-lead`, `/apollo:prospect` and `/apollo:sequence-load`), costs 1 credit per person. Bulk enrichment in `/apollo:prospect` and `/apollo:sequence-load` consumes 1 credit per person in the batch. According to the plugin's README, it "will always warn you before consuming credits."